A developer at a legal publisher splits long manuscripts before sending them to Claude, using size limits she copied into a spreadsheet months ago. She would rather read those limits live. The Claude API's beta List Models endpoint, `GET /v1/models`, returns a `data` array of `BetaModelInfo` objects that carry them.

Each object has a `type` that is always `"model"`, a unique `id`, and a `display_name` meant for people to read. Two fields hold token limits: `max_input_tokens` is the largest input context window, in tokens, and `max_tokens` is the highest value the model allows for the `max_tokens` request parameter. She uses the first to size her manuscript chunks and the second to cap her output setting. Either field can be `null`, so her code has to handle a missing number.